**OAuth over an MCP tunnel: purpose and when to skip it**

Tunneled OAuth sign-in is a Claude Enterprise setup that sends Claude's calls to an OAuth authorization server (your identity provider) through the same MCP tunnel that reaches the MCP server. It exists for authorization servers that only your network can reach, because members can't sign in from Claude without it. The setup is unnecessary when three conditions all hold: the authorization server is public, the endpoint URLs it publishes are public, and it has no source-IP allowlist that blocks Anthropic.